The principal who creates an agent with an IAM role on Claude Platform on AWS needs a permission of its own, apart from anything the role is allowed to do. This matters for Claude Managed Agents scheduled deployments (beta), whose runs create sessions as the role in `execution_identity`. The role has to sit in the same AWS account, and none of the managed policies supplies the permission. What the principal needs on that role is `iam:PassRole`.